**Is `purview_sensitivity_labels` a plain list of strings like "Confidential"?**

It's an object. Claude's Compliance API (labels are in beta for Claude Enterprise) returns Microsoft Purview labels as a `type`, which says whether Anthropic read the labels, plus a `labels` array:

```json
{
  "purview_sensitivity_labels": {
    "type": "found",
    "labels": [
      {
        "label_id": "1e5447a7-0548-4856-b1af-4c253c3ad016",
        "entra_tenant_id": "f44a5b26-9898-45b5-9cf1-e62a1a758d3c",
        "set_at": "2026-09-30T14:02:11Z",
        "has_protection": false
      }
    ]
  }
}
```

Every entry carries `label_id`, the GUID of the label. Model the remaining fields, such as `entra_tenant_id`, `set_at`, and `has_protection`, as optional, because each can be `null` or missing. Anyone able to edit the file can change or remove these values before upload.